The migration guide for Claude Fable 5.2 and Claude Mythos 5.2 has a prefix check section with a test that shows whether your code edits conversation history. Run it if your own code builds the `messages` array. The prefix check is the API's test of whether the `system` prompt, the `tools` or any earlier message changed after the model produced a thinking block. On Claude Fable 5.2, failing it returns a 400 error. Nothing changes for requests built by Claude Code, claude.ai, Claude Managed Agents or the Claude Agent SDK.